`~/.config/zoomus.conf` is a configuration file that the Dockerfile in the Zoom plugin's Linux transcription bot guide (anthropics/knowledge-work-plugins) creates as part of setting up PulseAudio for headless audio. The file contains a `[General]` section with a single setting, `system.audio.type=default`. The build step makes the `~/.config` directory first and then writes the file with `echo`.

```dockerfile
# Setup PulseAudio for headless audio
RUN mkdir -p ~/.config && \
    echo "[General]\nsystem.audio.type=default" > ~/.config/zoomus.conf
```